**Before choosing a Claude model, should I check whether it works with `/v1/messages`? And what is that endpoint's data-handling status?**

Support for the Messages API, Claude's direct model prompting interface at `/v1/messages`, does not need a model-by-model check, because it is available on every model. A model that has been retired on your platform is the exception in practice: all requests to a retired model fail.

On data handling, there are two statuses to know. The Messages API is eligible for HIPAA readiness. It is also eligible for zero data retention, covering standard API calls for generating Claude responses, but that eligibility has a condition: restrictions apply to the models classed as Covered Models. The model you pick can therefore matter for zero data retention even though it does not matter for API availability.